`client.beta.vaults.credentials.create` in the Python SDK adds a credential to an existing vault, an end user's credential collection in Claude Managed Agents (beta). The example registers an `mcp_oauth` credential for Slack's MCP server, with a `refresh` block so that Anthropic renews the access token at expiry.

```python
credential = client.beta.vaults.credentials.create(
    vault_id=vault.id,
    display_name="Alice's Slack",
    auth={
        "type": "mcp_oauth",
        "mcp_server_url": "https://mcp.slack.com/mcp",
        "access_token": "xoxp-...",
        "expires_at": "2099-12-31T23:59:59Z",
        "refresh": {
            "token_endpoint": "https://slack.com/api/oauth.v2.user.access",
            "client_id": "1234567890.0987654321",
            "scope": "channels:read chat:write",
            "refresh_token": "xoxe-1-...",
            "token_endpoint_auth": {
                "type": "client_secret_post",
                "client_secret": "abc123...",
            },
        },
    },
)
```